A language-school startup deploys its connector between Claude and the lesson planner through Argo CD. The developer supplied a token for the first install, and he is now sketching a script to keep one available forever, fearing that future syncs will fail without it.

The script is unnecessary when the certificates for the Claude Enterprise MCP tunnel stack are created with a setup token. A full Argo CD sync does run the stack's setup component again, unless `setup.skip` is `true` or the install uses its own server certificate. After its first successful run, though, the component makes no API call, so later syncs work with no token present.

The condition is that the first run succeeded. This behavior also belongs to the setup-token path; installs that use their own certificate authority follow different rules for later syncs.